**The triage memo in the subpoena-triage skill**

Anthropic's claude-for-legal repository includes a litigation-legal plugin, and its subpoena-triage skill analyzes a subpoena served on a company. Step 8 of the workflow produces a written memo, saved at:

```
~/.claude/plugins/config/claude-for-legal/litigation-legal/inbound/[slug]/triage.md
```

Here `[slug]` is the short identifier for the inbound item. The first line of the memo is a work-product header taken from the `## Outputs` section of the plugin config, and it differs by the user's role.

Below the title comes a notice headed "NOT A SUBSTITUTE FOR OUTSIDE COUNSEL." It describes the memo as a structured classification and scoping read meant to support fast decisions on deadlines, holds and engagement. Each rule reference is a starting-point heuristic. Jurisdiction-specific analysis, finalizing objections, motions practice and merit calls on privilege all require licensed counsel familiar with the forum, and the notice directs the reader to engage outside counsel for any subpoena above routine third-party document scope.

A header block records the slug, the date served, the entity served, the incoming file and the classification: third-party-docs, third-party-depo, party, CID (a regulatory civil investigative demand) or grand-jury. Twelve sections follow in this order:

1. Key fields
2. Categories sought
3. Custodians / systems likely implicated
4. Portfolio cross-check
5. Scope and burden analysis
6. Privilege analysis
7. Objections framework
8. Compliance plan
9. Deadlines
10. Immediate actions
11. Recommendation
12. Citation verification

The recommendation runs to two paragraphs. It states what to do, the objection posture, the production posture, whether outside counsel or the in-house team handles the objections, and whether to move to quash the subpoena.